**Converting my agent to Terraform: where does `"type": "mcp_toolset"` go?**

It turns into the key of a nested object. In the Terraform provider, a Claude Managed Agents (beta) agent is an `anthropic_beta_agent` resource, and its `tools` argument holds the Model Context Protocol (MCP) toolset as `mcp_toolset = { ... }` instead of JSON's `type` line:

```hcl
tools = [
  {
    mcp_toolset = {
      mcp_server_name = "github"
      default_config  = { enabled = false }
      configs = [
        { name = "list_issues", enabled = true },
      ]
    }
  },
]
```

The inner fields keep the same names as in JSON. This example disables the `github` server's tools by default and enables only `list_issues`.